A strategy manager at a software company has been asked to brief her executives on a smaller firm they might buy. She needs one compact document that evaluates the target, and she wonders whether it must fit on a single page.

The S&P Global plugin in Anthropic's financial-services GitHub repository includes a tear-sheet skill, which produces short company profiles as Word documents. Its Corporate Development reference defines a target evaluation profile for an internal Corp Dev team, meaning the in-house group assessing a potential acquisition.

The default length is 1-2 pages. The skill's reasoning is that Corp Dev teams are comfortable with denser profiles and won't penalize a second page if the content is substantive. Her brief can therefore run onto page two, provided that the extra material has substance.